**How do I stop my Managed Agents agent from consulting its advisor model? Would commenting out the `advisor` lines in Terraform do it?**

Commenting them out won't. When `subagents`, `workflows` or `advisor` disappears from your configuration, the agent keeps the value that it already has, so an advisor that was on stays on. The Anthropic Terraform provider turns one of these settings off only when you write `disabled = {}` inside it:

```hcl
resource "anthropic_beta_agent" "analyst" {
  # other arguments

  multiagent = {
    multiagent_20261001 = {
      advisor = { disabled = {} }
    }
  }
}
```

The other two settings of the `multiagent_20261001` type work the same way: `subagents = { disabled = {} }` and `workflows = { disabled = {} }`. Note that `anthropic_beta_agent` calls a beta API.